The Pricing page and the platform guide "Optimizing for cost and intelligence", both from Anthropic, have to be fetched before any Claude API cost lever is sized in `/claude-api cost-optimize`. Pricing is always where per-model prices come from, and remembered rates are never used. The guide is one of the published origins of the workflow's measured results. Where a fetched page shows a different measured figure from a quoted one, the page wins.